**One answer from both a paragraph and a graph?**

*Hey all. In my research PDF, the method is described in prose and the results appear only in a plot. I'd love a single reply comparing the two. Do I need separate Messages API calls, one for words and one for pictures?*

A single request is enough. With PDF support on an active Claude model such as `claude-opus-5-6`, the document arrives as a combination of extracted text and page images, and the response can draw on both kinds of content. Ask your comparison question directly, for example "Does the plot support what the method section claims?" Claude uses the PDF's contents in its reply when they are relevant to what you asked, so tie the question to the document.